Streaming refusals, meaning Claude streams stopped by a safety classifier, are always on and apply to all models in both the Messages API and Managed Agents. For the Messages API they are available on the Claude API, Claude Platform on AWS, Amazon Bedrock, Amazon Bedrock (bedrock-runtime), Claude Models on Google Cloud (Anthropic managed), Claude Models on Google Cloud (Google managed) and Microsoft Foundry. For Managed Agents the status is beta, on the Claude API and Claude Platform on AWS.